Scribd, Inc. scaled its Claude-based metadata generation to process over 100 million documents, according to Anthropic's case study. The company uses Claude to create metadata, such as descriptions, for user-uploaded content, a large portion of which previously lacked quality metadata. For context, its Scribd and Slideshare platforms hold hundreds of millions of documents and more.